**Why would a connector's authorization server need a timestamp during sign-up with Claude? Our OAuth code never tracked one.**

Because Claude's authorization request lasts only 30 minutes. In sign-up with Claude from a connector (a beta feature), your authorization server saves Claude's request in the browser session and records the current time with it. At the end of the flow, compare that time with the clock, and redirect to the request's `redirect_uri` only when less than 30 minutes have passed since the save. After that point, Claude refuses the redirect, so ask the person to connect again from Claude. The limit also affects new accounts: if you show sign-up steps, run them in the same browser session and keep them short.